**Q: My resumed Agent SDK reviewer already read the whole repo last cycle. Surely the follow-up prompt can just ask what changed?**

That risks missing new files, because a resumed agent can answer from what it read earlier. The Claude Cookbook's scheduled repository reviewer (Claude Agent SDK, Python) opens its follow-up prompt by telling the agent to list the repository's files again and read the sources as they stand now. The prompt then asks for these parts of the structured reply:

- `previous_review_id`: the id of the prior review
- `previous_finding_ids`: the ids of the findings that review reported
- findings that still apply, under the ids they had earlier
- `resolved`: ids of previous findings that no longer apply
- anything newly wrong, as a new finding with a one- or two-sentence summary
- `review_id`: the new review's id, echoed back